**How do I get self-hosted Claude Managed Agents?**

*I'd like to run the Managed Agents server on our own infrastructure. Who do I ask?*

Contact your Anthropic account team, because requests for access to self-hosted Claude Managed Agents go through them.

It's worth checking first whether your company already has it. If you're a member of a Claude Console organization that was granted access, sign in at https://platform.claude.com and switch to that organization.

After you have access, calling the API requires a running server, which you can start with the quickstart stack or deploy on Kubernetes. That server offers the same API as Anthropic's hosted Managed Agents service.